**Inputs for suggesting a community legal skill**

To recommend a community skill sensibly, Claude needs to know what kind of practice the user has, which skills are already installed, and what the registries offer. In Anthropic's claude-for-legal repository, the practice profile and the installed-skills list come from `~/.claude/plugins/config/claude-for-legal/legal-builder-hub/CLAUDE.md`, while the registry contents come from the cache kept by registry-browser. Loading these ahead of matching the user's recent work against the registry is an instruction in related-skills-surfacer, a skill in the legal-builder-hub plugin.